A tooling developer is building an internal module that lets teams attach their own request headers to trace deliveries, and she wants to validate the input before anything reaches the API.

The limits she needs are those of the `headers_wo` map on `anthropic_beta_telemetry_destination`, the Anthropic Terraform provider's resource for an OpenTelemetry destination:

- The map holds at most 20 headers.
- A name is at most 128 characters.
- Two names can't differ only in case, so `authorization` and `Authorization` can't both appear.
- A value is printable ASCII and at most 4,096 characters.
- A value can't begin or end with a space.
- Names and values together are at most 16,384 bytes.

The total is its own check. Five values of 4,096 characters each respect the per-value limit but together exceed 16,384 bytes.